**What actually goes into the calculation of a lever's maximum savings on the Claude API? Just my own spend, or some published benchmark?**

Both. One input is your workload's spend components, measured or estimated, such as what goes to shared input or reference material. The other is the measured expectations that Anthropic quantifies on its Cost Optimization page. For any per-model figure, use a copy of that page fetched as part of the analysis, because those figures change with each model release and memory is no substitute. If the fetch fails, carry the ceiling as a relative bucket ("largest / medium / small" or an order-of-magnitude band). Published results are directional, not guarantees, until validated on your own project.